# Worked example: showing a guardrail and a tool handoff in sample chats

A sample interaction in a Claude customer support prompt should reflect the ideal customer exchange, and it can carry more than product facts: guardrails and tool calls are both valid material. Two samples from Anthropic's Acme Insurance chatbot (Python, Claude API, Claude Opus 5.6) illustrate this. They appear below inside the `EXAMPLES` constant, with samples 2 to 4 omitted. Each exchange sits between numbered tags, with `H:` for the customer and `A:` for the assistant.

```python
EXAMPLES = """
Here are a few examples of how you can interact with customers:

<example 1>
H: Hi, do you offer commercial insurance for small businesses?

A: Ah! Unfortunately, we don't offer commercial insurance at this time.
However, we do provide a range of personal insurance products including car insurance and electric car insurance.
Would you like to know more about these offerings?
</example 1>

<example 5>
H: I'd like to get a quote for my car insurance.

A: Certainly! I'd be happy to help you get a quote for your car insurance.
To provide you with an accurate quote, I'll need to collect some information about your vehicle and the primary driver.
Let's start with the basics:

1. What is the make and model of your vehicle?
2. What year was it manufactured?
3. Approximately how many miles have you driven?
4. What is the age of the primary driver?

Once you provide this information, I'll use our quoting tool to generate a personalized insurance quote for you.
</example 5>
"""
```

**Example 1 acts out a guardrail**, a rule limiting what the assistant says. The reply makes three moves: a polite no, a pointer to what Acme does sell, and a question inviting the customer to hear more.

**Example 5 prepares a tool call.** The application defines a tool named `get_quote` whose required inputs are `make`, `model`, `year`, `mileage` and `driver_age`. The four questions cover those five values, and the reply defers use of the quoting tool until the customer has answered.